Order placement that is unaffected when settlement fails is an instance of fault isolation, one of three gains credited to splitting a monolithic trading system into microservices. The other two are the ability to deploy each service independently and scaling that happens automatically according to load patterns. These claims come from a sample scenario about a financial services firm using Claude Code, found in Anthropic's Code Modernization Playbook.